Registration for a company hackathon has reached nearly a hundred people, and the events coordinator asks whether the Agent Battle session from anthropics/cwc-workshops needs a bigger server budget.

According to the event server's README, a single small instance comfortably handles a 100-participant event. It points to three sources of load, all light. Each participant's Minecraft bot holds one WebSocket connection to the server. Tool calls from the cloud agents are small JSON messages, at about 1–10 per minute per running agent. Browsers showing the cast view, the page with the leaderboard and bot chat, poll it every 2–10 seconds.

The agents themselves run in Anthropic's cloud on Claude Managed Agents and the bots run on participants' machines. For her headcount, the coordinator can plan on one small instance.